Tomás reviews prompt changes for a Claude app that summarizes maintenance logs. He wants a quick verdict on each pull request, but running every test case takes too long to sit through.

A smoke eval fits. It takes few enough of the full suite's cases to finish while you wait, and it runs in CI (continuous integration) on each pull request, where its score passes or fails a check. The threshold is the lowest passing score.

Claude Academy's example, recorded in August 2026, shows the scale. The fictional consultancy Meridian picks 10 of its 50 cases to cover every kind of report and runs them on Claude Haiku 4.5 in about a minute. Its threshold is 88%, so nine of the ten cases must succeed. Results will differ on newer models. Tomás can likewise pick a small set that covers every kind of log.